Nobody at the landscaping supply wholesaler asked their new agent to go online, yet its first run checked mulch prices on the internet. The agent is built on Claude Managed Agents. The developer likes the behaviour but wants it confined to regional suppliers, aware of the warehouse's location, and capped at a few lookups.

Web search is part of the agent toolset in Managed Agents, and it is on by default once that toolset is added, which explains the surprise. Two of the three wishes are configurable: domain lists and `user_location` go on the toolset's `web_search` entry.

The cap is not. In Managed Agents, `max_uses`, `citations` and `cache_control` are not available for web search. A `max_uses` setting exists in the Messages API, where it is placed on a `web_search` tool in the request's `tools`.